**Looking up span names and attributes for Claude Platform traces**

*Writing dashboard queries against our Claude OpenTelemetry traces. Need exact span names and attribute keys. Is there a canonical list?*

Yes, Claude Platform has an OpenTelemetry span reference, at `https://platform.claude.com/docs/en/api/opentelemetry/spans.md`. A span is one unit of work within a trace, and the reference defines three things about Claude Platform's spans: their names, their parent and child relationships, and the attributes of each span. For dashboard queries, find the span you want by name, check which span is its parent and which are its children, and copy the attribute names from its entry. The page can be fetched as Markdown:

```bash
curl https://platform.claude.com/docs/en/api/opentelemetry/spans.md
```